**Q: Which headers does vault deletion take in the Claude API?**

Three are listed for the beta Delete a Vault endpoint (`DELETE /v1/vaults/{vault_id}`), and each is marked optional:

- `anthropic-version`, a string
- `anthropic-beta`, an array of `AnthropicBeta` values
- `anthropic-workspace-id`, a string

Although they are marked optional, every documented example sends `anthropic-version: 2026-10-21` and `anthropic-beta: managed-agents-2026-04-01`. Only the Claude Platform on AWS example adds `anthropic-workspace-id`. Authentication is sent in addition to these three headers; on `api.anthropic.com` the example uses `Authorization: Bearer $ANTHROPIC_API_KEY`.